To test the rules when a migration also redesigns the architecture, the Claude Code Migration Kit pairs adversarial review of the design doc with disposable full runs: the entire migration is executed cheaply, its output is reviewed, the rules are corrected and the run is discarded. A replacement is needed because differences between rule-following and native translations would reflect the redesign rather than the rules. The exercise being replaced is Step 2's bakeoff, which the kit declares invalid for redesigns.